The Claude Code communications kit, a Help Center resource for rolling out Claude Code, offers two prompt templates for debugging. For fixing a bug, with [file] swapped for a real file name:

```
the tests in [file] are failing — figure out why and fix it
```

For debugging a stack trace:

```
here's the stack trace — find the root cause, don't just paper over it
```

The first asks Claude Code for both a diagnosis and a fix, and the second steers it toward the underlying cause.